**Grouping Claude's access in Slack**

When Claude works in Slack, the connectors, Plugins, repositories, credentials, and domains available to it can be collected under one name. That collection can apply to a Slack channel or to a Slack workspace. Claude Tag calls it a Bundle, and the Claude API's beta Claude Tag organization methods describe it with an object of type `BetaClaudeTagBundle`.